**Q: My Claude Code plugin started with one MCP server defined right in the manifest, and now I'm adding a second. Should I keep piling them in there?**

Move them out. For multiple servers, the plugin-dev manifest reference says to always use an external file. The `mcpServers` field of `.claude-plugin/plugin.json` takes either a string path to a JSON file or an inline configuration object, and the default location is `./.mcp.json`.

```json
{
  "mcpServers": "./.mcp.json"
}
```

The reference recommends the inline form for simple plugins with a single server, under 20 lines. For complex plugins it recommends an external `.mcp.json` file. Your original one-server setup could fit the inline case, but two servers fall under the external-file guidance.